**Q: Someone on my team changed `aws_region` in our Bedrock provider block, and Terraform now says it "cannot tell" whether our stuff exists. Did we lose track of our Claude Managed Agents resources?**

Terraform still has them in state. On `platform = "bedrock"`, the Anthropic Terraform provider stops a run that reads or deletes a resource with `Cannot tell whether the resource exists` when the AWS account doesn't have Claude Managed Agents in the region set as `aws_region`. The resource isn't dropped from state when that happens.

Check the region first, given the recent edit. Then check `workspace_id`, since an Amazon Bedrock project that doesn't exist produces the same message. Once both values are right, rerun the command. Don't use `terraform state rm` to clear the error unless the resource is actually gone.